Amara maintains a nightly job at a university that pulls security results for each department's Claude organization. One department keeps returning "not found", although she can see that its ID was pasted correctly. Near the end of the run, a few other calls are refused with a 429.

On the Compliance API's security posture endpoint, `GET /v1/compliance/organizations/{organization_id}/security_posture`, a 404 covers three cases. The `organization_id` may name no organization, it may name one that the API key cannot read, or it may name one whose security controls are not available. A correct UUID rules out only the first case, so Amara should next check whether her key can read that organization. Her job shouldn't log the department as nonexistent on the strength of a 404.

The 429 responses have a separate cause: those requests were over a rate limit.